Command with Arguments is a pattern from the command-development skill in Anthropic's plugin-dev toolkit. It demonstrates how a Claude Code slash command accepts positional arguments: the `argument-hint` frontmatter field documents them, and the prompt body refers to them as `$1` and `$2`.

```markdown
---
description: Deploy to environment
argument-hint: [environment] [version]
---

Deploy to $1 environment using version $2
```

Here `$1` stands for the environment and `$2` for the version, matching the order given in the hint.